The email-sequence skill in Anthropic's Marketing plugin tells Claude to ask a follow-up question once a sequence is delivered. Claude offers five options: revise the copy or tone for any specific email, add a branching path for a specific scenario, create a variation for a different audience segment, draft the A/B test variants for the subject lines, or build a companion sequence. The skill's example of a companion sequence is a post-purchase follow-up after a lead nurture converts.